`client.messages.create` sends a message request to the Claude API from the Anthropic Ruby SDK. A basic call passes three keyword arguments: `model`, written here as the Symbol `:"claude-opus-5-6"` for Claude Opus 5.6; `max_tokens`, set to 16000; and `messages`, an array of hashes that each have a `role` and `content`.

```ruby
client = Anthropic::Client.new

message = client.messages.create(
  model: :"claude-opus-5-6",
  max_tokens: 16000,
  messages: [
    { role: "user", content: "What is the capital of France?" }
  ]
)
```